`write_to_file` saves a file downloaded from the Claude Files API to disk. In Python, call `client.files.download(file_id)` first, then call `write_to_file` on the returned object with the output path. Only files created by the code execution tool or by skills can be downloaded. This uses SDK 0.124.0 or later with no beta header, and the Files API is not available on Amazon Bedrock or Google Vertex AI.

```python
import anthropic

client = anthropic.Anthropic()

file_content = client.files.download("file_011CNha8iCJcU1wXNR6q4V8w")
file_content.write_to_file("output.txt")
```